**Detaching from a session without ending its loop**

A Claude Code user who has attached to a background session with a pending `/loop` wakeup has two choices at the idle prompt. To end the loop, the user presses Esc. To step away and let the loop continue, the user detaches with two presses of Ctrl+C, which works because version 2.1.295, released on October 8, 2026, stopped that shortcut from disturbing the pending wakeup.